**What's Meridian AI? I saw it in the Claude marketplace and can't tell what it's for.**

Meridian AI is a plugin listed in the Claude marketplace. It lets you ask Claude about information held in Meridian, and its tagline sums up the scope: "Query your deals, companies, documents, and more." The tool names hint at what "and more" means in practice, since the plugin also includes searches over people, meetings, notes, emails, interactions and reports. Its marketplace page carries an "Add to Claude" link. A typical use would be asking Claude about a particular deal or company that your firm tracks in Meridian.